**I'm preparing a talk on Claude. What was RLHF meant to achieve for it, and is there an Anthropic paper I can cite?**

Claude was trained with reinforcement learning from human feedback (RLHF) to be a more helpful assistant. As a technique, RLHF trains a pretrained language model to behave in line with human preferences, which can include following instructions more effectively or acting more like a chatbot. The feedback consists of humans ranking two or more example texts, after which reinforcement learning steers the model toward outputs resembling the higher-ranked ones. For your citation, Anthropic's paper on RLHF is available at https://arxiv.org/abs/2204.05862.